A solo developer wants a small model tailored to his invoicing product, but he has no time to write training examples by hand or keep tweaking settings. That labor is what traditional fine-tuning demands: developers manually craft training examples and continuously adjust parameters. Amazon Bedrock Model Distillation, which Anthropic announced in preview for Claude on December 3, 2024, automates the entire process, according to Anthropic.

It works in three steps:

1. It generates synthetic training data from Claude 3.5 Sonnet.
2. It trains and evaluates Claude 3 Haiku.
3. It hosts the final distilled model for inference.

Claude 3.5 Sonnet acts as the teacher whose knowledge is transferred, and Claude 3 Haiku is the student that receives it. Because hosting is the third step, the developer finishes with a distilled model that is already hosted for inference.